To review a proposed handbook change, Claude needs to know where the employee handbook is kept, which state supplements exist and what the update cadence is. In Anthropic's employment-legal plugin, all three items are read from `~/.claude/plugins/config/claude-for-legal/employment-legal/CLAUDE.md`. Loading that context is part of the instructions in the plugin's `handbook-updates` skill, published in the anthropics/claude-for-legal GitHub repository.